A university IT administrator, Tomás, keeps his department's plugins in a git repository and configured a credential for it. Automatic updates never reach the lab machines. In `main.log` he finds the words "anyone can read its repository".

Claude Desktop on 3P writes that message when a plugin marketplace entry has a credential but its repository is public. A plugin marketplace is the `marketplace.json` catalog that lists an organization's plugins. For a git marketplace with no pin, this message means that Claude Desktop neither installs nor updates anything from it automatically.

The damage is limited. Students and staff keep every plugin already on their machines, and they can still install and update plugins on their own. Tomás now knows what to look at: his unpinned entry supplies a credential, yet the repository behind it is open to the public.